**Choosing a skill in the Print on Demand Listings for Etsy plugin**

Sellers of print on demand (POD) products bring different questions to Claude, and the Print on Demand Listings for Etsy plugin in the Claude marketplace matches several of them to a particular skill. The guide below covers four of its five skills.

*"Can I sell this design, quote or piece of fan art?"* The matching skill is check-design-rights. Before anything is listed on Etsy, it examines the design or quote for brands, characters, song lyrics, teams and famous people.

*"Which of my products need better text?"* This goes to check-pod-products. It reviews POD products in Printify for four weaknesses, namely standard titles, missing tags, thin descriptions and copied text, and returns a list of what to fix first.

*"I'm planning a new T-shirt, mug or poster,"* or *"I'm looking for a niche."* Here find-pod-keywords applies. Given a design or theme, it finds Etsy keywords and tags and reports estimated searches and competition. The search figures are estimates.

*"I have a lot of products,"* or *"I have a new collection."* The skill for this is write-many-pod-listings, which produces Etsy listing text for a group in one go. A group can hold up to 20 Printify products, and every product receives a title and tags of its own.

The two checking skills look at different things: check-design-rights examines the design or quote itself, while check-pod-products examines the text already attached to products in Printify.